**Why a no-approvals session refused a file**

Gareth, an event planner, runs a local Cowork session with every approval switched off so it can work while he is on calls. He asked it to build a shareable page from a spreadsheet on his desktop, outside the folders he had given the session, and it declined to read the file.

This behavior arrived with Claude Code 2.1.268 (September 10, 2026). In local Cowork sessions set to skip all approvals, the Artifact tool began refusing a local file that is outside the session's folders, or behind a symlink, instead of reading it without asking. A symlink is a file system entry that points to another location.

A symlink to the spreadsheet would meet the same refusal. Gareth's option is to keep the actual file inside one of the session's folders, where neither condition applies.